**Our assistant on Claude Opus 5 keeps telling users it got something slightly wrong earlier. Can we quiet that down without hiding real errors?**

You can. Claude Opus 5 narrates corrections to its earlier statements more than prior models do, and in a user-facing product that can be unwelcome. Give it a test for which corrections deserve a mention, namely those that affect the user's code, conclusions or decisions:

```text
Only correct an earlier statement when the error would change the user's code, conclusions, or decisions. State corrections plainly and briefly, then continue the task. For slips that change nothing for the user, make the fix and move on without noting it.
```

Under this instruction, consequential errors still get a short, plain correction, and harmless slips get fixed without comment.